`CLAUDE_ENABLE_STREAM_WATCHDOG` controls Claude Code's event-level streaming idle watchdog, one of the timers that close a stalled streaming connection. Set it to `0` to force-disable the watchdog or to `1` to force-enable it. With the variable unset, the watchdog is on for all providers. The variable only switches the watchdog; its timeout comes from `CLAUDE_STREAM_IDLE_TIMEOUT_MS`. Other stall timers run alongside this one.

```bash
export CLAUDE_ENABLE_STREAM_WATCHDOG=0
claude
```